**I'm pretty new to Terraform. My Anthropic workspace is defined in the same config, so do I need to copy its ID by hand when I add a member to it? What does a typical block look like?**

There's no need to copy it. The documented example for `anthropic_workspace_member` in the Anthropic Terraform provider (public beta) fills in `workspace_id` by referencing the `id` of an `anthropic_workspace` resource:

```terraform
resource "anthropic_workspace_member" "example_workspace_member" {
  workspace_id   = anthropic_workspace.example_workspace.id
  user_id        = "user_01WxYzAbCdEfGhJkMnPqRsTu"
  workspace_role = "workspace_admin"
}
```

The `user_id` in that block is written as a literal string starting with `user_`. It is a placeholder, so swap in the ID of the actual User. The example grants the role `"workspace_admin"` through `workspace_role`.